`allow_1p` is a Claude Office add-in configuration key that governs the **Back** button leading to Claude.ai sign-in. Its default is `allow_1p=0`. Under that default, whenever any enterprise config key is present, users arrive at the enterprise connection screen and the **Back** button is hidden. An admin who wants the button to remain available sets the key to 1 when generating the manifest:

```bash
allow_1p=1
```